Every morning, a plant manager wants to see each machine's numbers placed on a picture of the shop floor, and she does not want to attach the same drawing each day. Anthropic's claude-for-manufacturing plugin has a floor layout contract for exactly this purpose.

She gives Claude the floor plan once. Every later report, in any new task, draws each machine's figures where that machine sits, with no re-upload. This works because what was read from the drawing is stored inside the plant profile, one section per site. The `daily-production-report` skill writes that layout in an attended setup turn, after she has confirmed the machine matches and typed a name or role. On every later run, the skill reads the layout at step 9a to draw the floor view.